**Entering text where the focus is**

Text entry in the Claude Messages API browser toolset happens at whatever currently has focus. The characters are supplied as a literal string in a field called `text`, as in this input:

```json
{ "text": "quarterly report" }
```

That object is a `BrowserTypeInput`, and the action that consumes it carries the name `type` in its `tool_use` block.